**Q: Zoom already generates a PIN for each cobrowse session. Why would anyone bother supplying their own?**

The Zoom Cobrowse SDK get-started guide, found in the Zoom plugin of anthropics/knowledge-work-plugins, lists three things that Bring Your Own PIN (BYOP) enables. BYOP is the mode in which your app provides a custom code in place of Zoom's auto-generated 6-digit PIN. The first is integration with existing support ticket systems. The second is the use of case or ticket IDs as the PINs that agents enter to connect, within the limit of 1-10 letters and numbers. The third is npm integration for building a custom agent UI.